# Design note: credentials in a LiteLLM gateway for the Claude Office add-ins

When LiteLLM, a third-party proxy, serves as the LLM gateway for Claude for M365, three kinds of secret are involved. Each has its own holder and handling rule, and all should be settled before users connect.

**Master key, for administrators.** This key grants full admin access to the proxy, so only administrators receive it. It is a long random value that starts with `sk-` and lives in a secret manager. Anthropic's example configurations load it from the environment variable `LITELLM_MASTER_KEY`, which has to be set ahead of startup. With no master key, LiteLLM lets every request through unauthenticated.

**Virtual keys, for users.** The gateway token that a person uses in the add-in is a LiteLLM virtual key, created per user or per team. Virtual keys work only when the proxy has a database connected. They stay out of extension attributes, and they are never assigned to a proxy admin user, because that ownership lets the key call LiteLLM's admin endpoints.

**Provider credential, for the gateway.** LiteLLM has pass-through routes that forward any provider path with this credential, without any `config.yaml` entry. The credential should be dedicated to this gateway.

**When to rotate everything.** LiteLLM 1.82.7, 1.82.8 and 1.107.0 on PyPI carried credential-stealing malware and must not be installed, and the Docker tags `v1.107.0`, `latest`, `main-latest` and `main-stable` pointed to a compromised image for part of October 21, 2026. Treat a host that installed one of those versions, or pulled or started one of those images that day, as compromised. Run nothing else on it until you have followed LiteLLM's March 2026 or October 2026 incident steps, which include rotating every credential the host could reach.